An engineer has returned Liam's ticket with the comment "can't make it happen." Liam, who supports an analytics product, had written only that the customer tried to export and it failed.

According to the customer-escalation skill in Anthropic's customer-support plugin, good reproduction steps (instructions that let someone else trigger the bug) are the single most valuable thing in a bug escalation. Its first three practices address Liam's mistake.

First, start from a clean state by describing the starting point: account type, configuration and permissions. Second, be specific. The skill's example is to write "Click the Export button in the top-right of the Dashboard page" rather than "try to export". Third, include exact values, such as specific inputs, dates and IDs, instead of "enter some data".

Liam rewrites the ticket with the account's setup, each click by name and location, and the actual date range and report ID.